An operations lead at a startup sees AI powering the customer-facing product while support and sales still run by hand. She asks whether other companies use the same model on both sides of the business.

Anything does, according to Anthropic's case study. Claude runs throughout Anything's stack: in the core product-building agent that users work with, in subroutines within that agent, and in internal processes that improve development workflows.

Beyond the product, Anything uses Claude internally to power agentic workflows, meaning tasks carried out by AI agents, in four areas. These are support, inbound sales, product feedback analysis, and improving parts of the company's own codebase. For the last of these, Anything uses Claude Code. The operations lead will find both of her manual areas, support and sales, on that list.